The Supersei CRM connector, which lets Claude act in the Supersei sales CRM, handles single and bulk actions differently, according to its Claude marketplace listing. For a single send or a booking, the exact text or slot is shown first. A bulk action is prepared as a draft and needs a confirmed count. The listing presents both rules under the statement "Safety is built in."